A user who belonged to an RBAC (role-based access control) group for only part of a UTC day still matches that group in the day's activity summary, since holding the group at any moment of the day is enough. This rule is called time-of-usage attribution. It governs the `rbac_group_id` filter, written `filter[]=rbac_group_id:{id}`, on Get Activity Summaries (`GET /v1/organizations/analytics/summaries`), the beta Claude API endpoint that Claude Enterprise organizations call with a `read:analytics` key.